# Reading guide: beginnings, outcomes and multi-meaning types in the Compliance API

Activity types in the Compliance API feed (`GET /v1/compliance/activities`) vary in how much a name alone tells you. Some mark a start, some mark an outcome, and some cover several events.

## Types that mark a start or a request

`org_sso_add_initiated` says that single sign-on (SSO) setup was initiated. `org_sync_deleting_synchronized_files_started` says that deletion of synchronized files began. `org_product_data_deletion_requested` says that deleting a product's data for all of the organization's members was requested. `org_library_submission_created` says that a member put forward their own skill or plugin for publication in the organization library.

## Types that name one outcome

An SSO connection's state changes are `org_sso_connection_activated`, `org_sso_connection_deactivated` and `org_sso_connection_deleted`. Synchronized files having been deleted is `org_sync_synchronized_files_deleted`. A library submission taken back while pending, before any reviewer's decision, is `org_library_submission_withdrawn`.

## Types that cover several events

`org_library_submission_resolved` can mean accepted, denied, or that an accepted submission finished publishing. `org_security_control_attestation_updated` can mean that an administrator recorded, changed, renewed or cleared the organization's attestation for a security control, or that the attestation ended automatically.

The toggle types name no direction: `org_sso_toggled` covers SSO going on or off, and `org_sso_scim_welcome_email_toggled` and `org_sso_seat_tier_assignment_toggled` likewise report a toggle. `org_sso_provisioning_mode_changed`, `org_sso_group_role_mappings_updated` and `org_sso_seat_tier_mappings_updated` report that something changed without naming the new value. The response's `data` schema describes the additional fields that each type returns.